**Our clinic runs on Clio. I heard the Claude for Law School Clinics plugin already pulls case data from it. True?**

Not yet. The plugin's README notes Clio only as an optional future integration, and it says that 120+ law schools use Clio for case management. For now the plugin starts with file upload, so you supply case material as files. According to the README, a Clio connector would let two commands pull case data directly: `/client-intake`, the structured intake command, and `/status`, which writes case summaries for a client, internal or court audience.